If one person's projects and design systems stay behind in standalone Claude Design after an Enterprise organization with custom roles moves to Claude, a gap in that person's role is one possible cause. Their work waits in the standalone version until the role is corrected. The permissions to look for are Artifacts for anyone who owns a project, Design systems for anyone who owns a design system, and Design for project owners in organizations with the HIPAA-ready configuration.